"Why didn't it ask to wait?" a developer wonders while reading logs from an architecture tool. Daylight and energy simulations started together. Claude described the daylight findings and then simply finished its reply, with the energy job still going.

Nothing went wrong. With async tools on the Claude API, where a slow custom tool call first gets a running result and later its output, Claude can end its turn during a running call, for example to report on one call while another runs or to answer the user. There's no call to the `wait` tool to answer here. The application waits until a running call has a result, then sends it as a late result under the original call's ID:

```json
{
  "role": "user",
  "content": [
    { "type": "tool_result", "tool_use_id": "toolu_01", "content": "Energy use: 84 kWh per square meter per year" }
  ]
}
```

The late result can be the whole message, unless Claude's response was empty (no `content` blocks), a case that's handled separately.